A plugin package is how several skills are distributed together in Claude for Government. The smallest valid one is the manifest at `.claude-plugin/plugin.json` plus a skill folder under `skills/`. The manifest can be this short:

```json
{"name": "acme-skills", "version": "1.0.0", "description": "Agency writing skills"}
```

Each skill is one folder, such as `skills/brand-guidelines/`, holding a `SKILL.md` with any reference files like `palette.csv` beside it. The frontmatter of `SKILL.md` needs a `description` and a `name` that matches the folder name. An upload containing scripts or binary assets is rejected.